Blank output is what an airport parking operator's engineer gets from one install while printing certificate authority (CA) fingerprints after a token leak. A second install prints a value, but the Owner can't find it under **Certificates** on the tunnel's page. Both installs have connected in the past to the Claude Enterprise MCP tunnel that serves garage occupancy data.

Neither install should simply be skipped. A proxy can use an old CA that the fingerprint command doesn't print. When an install that has ever connected to the tunnel prints either nothing or a fingerprint that an Owner doesn't find under **Certificates**, the engineer adds its old fingerprint from the team's records to the list of expected CAs. The Owner helps with this step, then compares the finished list with the tunnel's page.